Even a repository with only one skill has to wrap that skill in a folder. Dropping the `SKILL.md` file straight into the root `.claude/skills` directory of a GitHub repository means that the session-start scan in Claude Managed Agents (beta) misses it, because no skill directory surrounds the file. Creating a directory for the skill, such as `code-review`, and moving the file into it fixes the layout. The result matches the one pattern that discovery accepts in a mounted repository:

```
.claude/skills/<skill-name>/SKILL.md
```